Update Bundle Repositories, the beta Claude API endpoint that replaces a Claude Tag Bundle's GitHub repository lists, leaves alone any access that a read of the Bundle's repositories does not return. There is one exception. Adding an entry of the form `owner/*`, such as `acme-labs/*`, removes access to a repository that Claude's GitHub App no longer reaches in that GitHub organization.